# Handover notes: finishing a customer's Amazon S3 bucket in the Claude Console

Priya started connecting a customer-held Amazon S3 bucket for Enterprise Frontier Safeguards (EFS) on Claude Platform and left these notes for Tomás, who will finish the job.

**Confirmed before starting**

- Both of us have the Organization Admin role, which this setup requires.
- The customer is onboarded, and Anthropic approved their user profile.
- Our organization has access to EFS. We aren't registering the customer's key. If that changes, check our access to customer-managed keys first.
- EFS is in beta, so I spoke with our Anthropic account team before attaching the bucket.

**Done today**

1. Opened the Data retention page with **Organization** selected at the top.
2. Followed **Connect storage** under **Storage destinations**.
3. Selected **Use this storage destination exclusively for one of your customers** and chose the customer's user profile. This has to happen while connecting, because the profile can't be added afterward and a bucket without it can receive other customers' data. If the checkbox hadn't appeared, the right move was to cancel and register the bucket with the Admin API.
4. At **Create in AWS**, gave the customer what the step showed so that they can run the setup. A Google Cloud Storage bucket has a **Create in Google Cloud** step in the same place.
5. Closed the dialog box.

**Left for you**

1. Wait until the customer confirms that they ran the setup.
2. Click **Finish setup** beside the bucket, since the dialog box was closed.
3. Click **Test setup**. The 10-minute wait for grants to take effect applies to Google Cloud Storage buckets, and this one is on Amazon S3.
4. Select the bucket for the customer's workspace. The Console doesn't allow this until the test passes.